**Customers often leave our Claude support chat to go check something, then come back. Does my backend need to account for that?**

It should. The characteristic to build is context retention, which means maintaining the context of the conversation when a user navigates away and returns. It is important for continuity in conversations. Picture a customer discussing car insurance who leaves the chat to find a detail about their vehicle: with context retained, the conversation can carry on when they return. Context retention can be part of the HTTP service that wraps your Claude chatbot code, such as one built with Flask or FastAPI. If you stream replies, also save each full response so the returning customer can still view it.